Mei, counsel at a medical supply distributor, is sending a second reminder to employees who must keep documents, and she has added two people. She wants to know what the letter will say and which records change.

In Anthropic's claude-for-legal litigation-legal plugin, the legal-hold skill's `--refresh` mode drafts a notice similar to the original one. It opens with "This is a reaffirmation of the legal hold originally issued [date]." It then lists the current scope, amended if needed, and requests re-acknowledgment from the custodians, the people holding relevant material.

Three things get written for the matter. The notice is saved as `legal-hold-v[N].docx` with the next version number. `history.md` gains an entry. In `_log.yaml`, `last_refresh` and `next_refresh` are updated, and the `custodians` list is modified if it changed, as it has with Mei's two additions.